**Since a Claude batch can run for up to 24 hours, the prompt cache sticks around that long too, correct?**

No, the two clocks are different. The 24 hours is the batch's expiration window in Claude's Message Batches API. Prompt cache entries, created for content marked with a `cache_control` block such as `{"type": "ephemeral"}`, expire after a 5-minute lifetime.

That short lifetime is the reason for one of the recommended practices: maintain a steady stream of requests so that entries don't expire, which makes cache hits more likely. Even with steady traffic, hits in batches remain best-effort, because requests are processed asynchronously and concurrently. Identical `cache_control` blocks in every request help as well.